`~~category` is the placeholder pattern used in the files of the Customer Support plugin, part of Anthropic's `anthropics/knowledge-work-plugins` repository on GitHub. Two tildes come first, followed by the name of a kind of tool, and the whole expression stands for whatever tool the user connects in that category. As an example, `~~support platform` might mean Intercom, Zendesk, or any other support tool that has an MCP server. Which product the placeholder refers to depends on what the user has connected.